LiteLLM in passthrough mode and Cloudflare AI Gateway both forward `anthropic-beta` headers and `tool_reference` content blocks. This matters for Claude Desktop on 3P (third-party deployments), where MCP tool search, the on-demand loading of MCP tool schemas, makes sessions send the `tool-search-tool-2025-10-19` value in the `anthropic-beta` header along with `tool_reference` blocks. For LiteLLM, the statement applies to passthrough mode.